Dispatchers at a bike courier service watch route assignments appear live as Claude streams them. A proxy in front of the app kills any connection that stays quiet for 15 seconds, and the app fires `assign_rider` from whatever tool input it has gathered so far. Since adopting Claude Opus 5.6, streams get cut off midway.

Streaming with structured outputs (schema-shaped JSON) or strict tool use (tools marked `strict: true`) behaves differently on Claude Opus 5.6. Output comes in bigger pieces, and as much as 30 seconds can pass between events. A 15-second idle timeout is too short and has to be raised to cover that gap.

The app must also wait for a tool call's `content_block_stop` event. A call that never receives one is unfinished: it shouldn't be run or sent back in the conversation. A stream in that state can close with an `error` event.